# Questions about all-object egress lists

Claude Desktop on third-party (3P) 20.3155.0 and later accepts objects such as `{ "host": "*", "tools": ["WebFetch"] }` in `allowedEgressHosts`, the agent's host allowlist. Several components never see those objects, which matters most when the list contains nothing else.

**Does such a list restrict the built-in browser?**
No. The built-in browser, previewed pages and MCP Apps honor only non-object entries. Given objects alone, they regard the list as unset, so neither the sites Claude opens in the browser nor the content that previews load are limited. Adding `"none.invalid"`, an entry that matches no website, and keeping `builtinBrowserAllowedDomains` empty holds them closed.

**Will Claude Code in the terminal respect it?**
Where terminal Claude Code follows your Enterprise Admin Console settings, objects don't reach it. The sandbox then isn't turned on by the list, and shell commands can contact any host. Limiting them requires hosts listed by name.

**What does the console give a device on an older version?**
It strips the objects for anything before 20.3155.0. With no other entries left, the device gets no list, and Claude's built-in browser on it is unrestricted.

**Can a Claude apps gateway carry these entries?**
Not under `coworkEgressAllowedHosts`, the key's earlier name: objects or `$packageManagers` there keep the gateway from starting. Under `allowedEgressHosts` the gateway logs a warning at start and passes them along. The catch is that Claude Desktop before 19.28495.0 doesn't recognize that name and treats the list as unset. On those versions, shell commands in the sandbox and Web Fetch in the Claude tab get to no host, and the built-in browser may open any site.